Priya leads a five-person backend team and wants one setup in which Claude can help with the chores around writing software: the daily update, looking over a colleague's changes, recording why a design was chosen, and handling an outage. The engineering plugin in Anthropic's `anthropics/knowledge-work-plugins` GitHub repository is built for that spread of work. It is a software engineering plugin that helps with standups, code review, architecture decisions, incident response, debugging and technical documentation. A plugin in this repository bundles skills, connectors, slash commands and sub-agents for one job function. Two of Priya's developers work in Claude Code while she prefers a desktop app, and both can use it: the plugin is primarily designed for Cowork, Anthropic's agentic desktop application, though it also works in Claude Code.